**Q: Claude Code won't even start. It says it can't load my organization's settings. I thought that was only ever a warning?**

Sometimes it blocks the session. When your organization's settings, including its server-managed settings, have to load before a session can begin and Claude Code can't load them, the session doesn't start. The message looks like this example:

```text
Claude Code couldn't reach Anthropic to load your organization's settings (could not connect). <Organization name> requires them before a session can start.
```

You may be thinking of "Remote managed settings failed to load," a separate warning under which the session runs on a cached policy or with no remote policy. For the blocking message, the stated cause, here `could not connect`, tells you which fix applies.